A developer on a support-tools team wrote a Claude Code hook that logs each prompt to a ticket tracker. Teammates often paste screenshots of broken screens, and her script could not tell when a prompt came with a picture, so she asked everyone to type "see screenshot" by hand.

The `UserPromptSubmit` hook, which runs when a prompt is submitted, now carries what she needs. Claude Code 2.1.348 (December 15, 2026) added `attachments` to that hook's input. It holds the images and documents sent with the prompt, and each image comes with a file path.

Her script can read `attachments` from the hook input, check whether anything was sent, and use each image's path to copy the screenshot to the ticket. The file path was added for images. She can run `claude --version` to confirm that she has 2.1.348 or later.